**Q: How much detail is supposed to go in the scaffolds and conferring rows of the tier table when Claude differentiates a social studies lesson?**

Very little per cell. In the Tier Design table of the teacher plan, Anthropic's `k12-lesson-differentiation` skill limits Scaffolds / extension cells to fragments of at most 25 words. The Below cell names the scaffolds in play, the At cell names its supports, and the Above cell names the extension and says which R7 quality type it meets.

R7 is the skill's rule on progressive scaffolding, and it lists four extension types: new cognitive operation, historiographic or disciplinary insight, forward-standard preview, and open generative task.

The Conferring move row gives one specific prompt for each tier.